`BetaAnalyticsCostMetrics` is an object defined for the Claude API's beta organization analytics cost endpoint, `GET /v1/organizations/analytics/cost`. Its description reads "The cost of one row." The endpoint, titled "Get Cost By Dimension", gives cost in USD over a date range broken out by dimension, and this object represents what a single row of that breakdown cost.